`OTEL_LOG_TOOL_DETAILS` gates four tool-specific attributes on the `claude_code.tool` span in Claude Code's OpenTelemetry traces (beta). With the variable set, the span includes `file_path` (the target file for Read, Edit and Write), `full_command` (the command string for Bash), `skill_name` (for the Skill tool) and `subagent_type` (for the Agent tool or the legacy Task tool). Without it, these attributes are left off the span.

```bash
export OTEL_LOG_TOOL_DETAILS=1
```